Mei-Ling is planning a small Rust command-line tool for her university's IT office. It should let staff manage the callback addresses registered for their Anthropic organization, and she wants to know which subcommands to sketch before writing any code.

Those addresses are organization webhook endpoints. The Anthropic Rust SDK manages them through a resource in its beta namespace:

```rust
client.beta().organization().webhooks()
```

Every call goes to a path under `/v1/organizations/webhooks`, and there are six methods, which gives Mei-Ling six subcommands. `create` makes an endpoint, `retrieve` fetches one, `update` changes one, `list` returns a page of them, and `delete` removes one. The sixth, `regenerate_signing_secret`, regenerates an endpoint's signing secret. Each method takes its own params type, such as `WebhookCreateParams` for `create` or `WebhookListParams` for `list`.